**Added a connector on claude.ai. Not in `/mcp`. How do I fix it?**

Start by checking how Claude Code is authenticated, because it fetches claude.ai connectors only when a claude.ai subscription login is the active method. Run this in Claude Code:

```text
/status
```

If something else is supplying the credential, clear it. That means unsetting the environment variable (such as `ANTHROPIC_API_KEY` or `ANTHROPIC_AUTH_TOKEN`), removing the `apiKeyHelper` setting, or switching off the active Anthropic profile, whichever applies. Then sign in and select your claude.ai account:

```text
/login
```

Open `/mcp` again to look for the connector.